**Working on top of force-pushed feature branches**

Force-pushes happen on the branches that hold unreleased Claude API features, one branch per feature, and any hand-written code for such a feature is aimed at its branch. A contributor to Anthropic's Claude SDKs or CLI moves the work over by giving the new base and the SHA of the old base. The shared rule for the SDKs and the CLI names the command: `git rebase --onto <new-base> <old-base-sha>`.